**Trying out an organization link for ZDR: safe to experiment?**

*We run two Claude Platform organizations, and both will offer zero data retention (ZDR) to our customers. My plan is to link them in the Verification Portal, see how it goes, and split them again if it's awkward.*

Treat the link as permanent from your side, because you can't undo it yourself. Make the decision first. If the organizations should stay separate, leave them unlinked and have an admin accept the ZDR terms in each one. If you're happy to join them, check for reasons to wait, link them at https://portal.anthropic.com/linked-accounts, and accept once. Skipping the link costs you one additional acceptance per organization.